**I opened a second stream on the same Managed Agents session and it gets no incremental text, though the first one does. Isn't that setting stored on the session?**

No. Live previews, the incremental text events in Claude Managed Agents (beta), are requested by each stream connection, and the session doesn't remember the choice. Your second connection has to opt in itself by adding the `event_deltas[]` query parameter, repeated once for each event type it wants previewed.

With the Python SDK, pass the types as a list when you open the stream:

```python
stream = client.beta.sessions.events.stream(
    session_id=session.id,
    event_deltas=["agent.message"],
)
```

A connection opened after a model request has started receives no deltas for that in-flight event.